Say a Python service creates the beta Claude Platform on AWS client, `AnthropicAWS`, without `aws_region`, and its environment has no `AWS_REGION` either. The client has another variable to try before giving up: `AWS_DEFAULT_REGION`. Had the code passed `aws_region`, or had `AWS_REGION` been set, that value would have been used and the fallback skipped. The TypeScript, C#, Go, PHP, Ruby and Rust SDKs try the same fallback at the same point. Java is the one SDK that does not follow this sequence.